**Q: I'm new to this and a bit nervous. If Claude runs a shell command during a Cowork task, could it rummage through everything on my laptop? I use Claude Desktop on Claude for Government.**

Not from the sandbox. In Cowork, shell commands run inside a local virtual machine, and they can work on only three things: the folders you attached, a scratch area, and read-only reference material such as skill and plugin directories. The rest of your files are out of their reach. The same sandbox handles file analysis in Chat. This limit describes the virtual machine only. Code sessions, the mode for software development, run on the workstation itself rather than in the virtual machine.